Two groups at a game studio both want to watch the same traffic. The platform team uses one monitoring tool, the live-operations team uses another, and Mei wonders whether pointing the second tool at their shared workspace will steal data from the first.

It won't. In the Claude API, a telemetry destination is an OpenTelemetry destination registered for the organization, and several destinations can cover the same workspace. Each one receives that workspace's spans, the trace records the API exports, while it is enabled. The condition matters: a destination's state decides whether it receives deliveries, so a disabled one gets nothing until it is enabled again. Mei can register a second destination with `POST /v1/organizations/telemetry_destinations`, have it cover the shared workspace, and both teams will get the spans as long as both destinations stay enabled.